**Spotting classifier decisions in Cowork's permission events**

When the classifier behind Cowork's Auto mode (labeled **Automatically approve**) rules on a tool call, the exported `tool_decision` event gives `"config"` as its `source`. The same holds when the classifier supplies no verdict and Cowork denies the call for that reason. What marks these events is an extra attribute, sent by Claude Desktop from version 3.1623.0, though not every Auto mode call has it. In the OpenTelemetry export for Team and Enterprise plans, that attribute is `classifier_verdict`.